**Do breakpoints from the first request of a thread persist?**

*With Claude API message threads I send `system` and `tools` only on the first request. I put cache breakpoints on them. Do those still do anything on turn ten, and can I shift one later?*

They still work. On a message thread (beta header `message-threads-2026-08-12`), the first request is the create request, and later ones are continue requests carrying only new messages. A `cache_control` breakpoint from the create request stays effective on all later turns when it sits on `tools`, on `system`, or on any message block other than the final one.

Shifting one isn't possible. Once sent, a breakpoint can be neither relocated nor removed, since a continue request has no way to resend an earlier message. Choose those positions before you create the thread.